Long jobs cost a print shop far more than short ones, although the instruction to its agent barely changes. The agent, on Claude Sonnet 5, sets up print runs in desktop layout software and also uses shell commands and file edits. The developer had counted only the fixed cost of declaring screen control.

Claude's computer use tool follows standard tool use pricing, and the definition overhead (about 4,590 input tokens for `computer_toolset_20260801` with default members on Claude Sonnet 5) is only one part. Screenshot and zoom images that the application returns in tool results are billed as image input. Tool execution results returned to Claude consume tokens too. The bash and text editor tools used alongside computer use carry their own token costs.

She rebuilds the estimate with separate lines for the toolset definition, returned images, other tool results, and the bash and text editor tools.